Doppel's self-healing detection loop proposes changes to how the company detects email threats, but most proposals never reach a person. A separate Claude validator, which checks that a change generalizes beyond its example, and the evals that score it filter proposals first. A human then reviews only the best candidate from each run. At the time of Anthropic's case study, a person still reviewed, validated and deployed each fix at Doppel.